**Q: I've used Claude's Messages API for a long time and assumed that any parameter set valid there is valid in a batch. Are some off limits?**

Four settings are. A request inside Claude's Message Batches API cannot set any of these:

- `stream`
- `speed`
- `fallbacks`
- `max_tokens: 0`

Note the difference in the last item. The first three parameters can't be set on a batch request, whereas `max_tokens` is a normal part of one (`max_tokens=16000`, for example) and only the value `0` is ruled out. If one helper function builds parameters for both live calls and batches, have it drop `stream`, `speed` and `fallbacks` on the batch path and check that `max_tokens` isn't zero. Async tools are excluded as well: no wait tool, and no `status` on a `tool_result`.